**Code review: a PDF batch entry for the Message Batches API**

A pull request adds bulk PDF analysis with the Anthropic Python SDK and `claude-opus-5-6`. The author copied a regular Messages call into the batch list, where `doc` is a base64 `document` block:

```python
message_batch = client.messages.batches.create(
    requests=[
        {
            "model": "claude-opus-5-6",
            "max_tokens": 1024,
            "messages": [{"role": "user", "content": [doc]}],
        }
    ]
)
save_answers(message_batch)  # the team's own helper
```

**Comment 1: entry shape.** Choosing the Message Batches API is right, since it processes many PDFs in one request. Each item in `requests`, though, needs a `custom_id` and a `params` object. Move `model`, `max_tokens` and `messages` under `params`.

**Comment 2: missing question.** The content list holds only the document. Add a `text` block after it with the prompt. The `document` block needs no change for batching, because it is identical to the one a regular Messages call uses.

**Comment 3: timing.** `save_answers` treats the batch as finished. Processing is asynchronous, so check progress first and retrieve results once the batch has ended.

The revised submission, with `pdf_data` holding the base64-encoded file:

```python
doc = {
    "type": "document",
    "source": {"type": "base64", "media_type": "application/pdf", "data": pdf_data},
}

message_batch = client.messages.batches.create(
    requests=[
        {
            "custom_id": "my-first-request",
            "params": {
                "model": "claude-opus-5-6",
                "max_tokens": 1024,
                "messages": [
                    {
                        "role": "user",
                        "content": [
                            doc,
                            {"type": "text", "text": "Extract 5 key insights from this document."},
                        ],
                    }
                ],
            },
        }
    ]
)
```

**Comment 4: more prompts later.** To ask a second question of this PDF, keep the existing `pdf_data` and add another entry with a new `custom_id` and its own text.